A consultant scoping an integration for a client needs to know everything that Linear's API lets her read or change, and she would rather get the list from the live service than compile it by hand. One introspection query, a query that describes the schema itself, produces it. The `linear-api` skill in Anthropic's claude-tag-plugins repository shows it in its Linear GraphQL API reference:

```graphql
{ __schema { queryType { fields { name description } } mutationType { fields { name } } } }
```

The `queryType` part returns every root query field with its `name` and `description`. The `mutationType` part returns every root mutation field, by `name` only in this query. She can scan the first list for reads and the second for writes.